Context rot is the degradation of a language model's accuracy and recall as the token count in its context window grows. The context window is the text the model can reference while responding. A larger window does allow a Claude model to handle longer and more complex prompts, yet additional context is not automatically an improvement. Because of context rot, a developer on Claude Platform should treat curating what goes into the window as being just as important as the amount of space available.